**Q: I'm new to admin work. My coworker and I both have custom roles on Claude Enterprise, but her organization settings list Billing and mine don't show it anywhere. Did something fail to load?**

Probably nothing failed. Organization settings show each member only the sections that their admin permissions cover. When a member lacks a specific admin permission, that section doesn't appear at all. Her custom role grants the Billing permission at View or Manage, and yours evidently doesn't. If you only need to look at plan details or invoices, "Can view" is enough, since it shows the same pages with the controls disabled or read-only. An Owner, a Primary Owner, or someone whose custom role has Identity & Access set to "Can manage" can edit roles under Organization settings > Roles.